**New to Claude Code here. People mention "system reminders." Am I supposed to be writing those?**

No, you never send one yourself. A system reminder is a message that Claude Code inserts into the conversation so that Claude has context it needs. Claude Code does this in its role as the harness, the layer of tools, context management, and execution environment around the model. Reminders get added as the session runs, for example at session start or when a hook returns text. Claude then reads them together with your own messages.